**Spotted `mcp.max_result_bytes` while reviewing our self-hosted Claude Managed Agents config. What does it control, and why would I touch it?**

It governs how much of a Model Context Protocol (MCP) tool result your server stores. `mcp.max_result_bytes` belongs to the MCP server settings of a self-hosted Claude Managed Agents server. Left as it is, the server stores up to 8 MiB of a result. You lower the value when you want the server to store less than that.

Two related behaviors are worth keeping separate from this setting in your head. A response over 8 MiB is refused, and the model reads an error instead of the result. A long result is shortened, so the model might read only part of what was stored.